Cloud engineer Nadia wanted Claude Code to stay away from her AWS account except for listing storage buckets. She set up two permission rules, a broad block and a narrow exception, and the listing command is still blocked:

```
Deny:  Bash(aws *)
Allow: Bash(aws s3 ls)
```

Claude Code evaluates deny rules before allow rules, and an allow rule cannot carve an exception out of a deny rule. `Bash(aws *)` blocks every matching call, including `aws s3 ls`, even though the allow rule is narrower. For the listing to run, no deny rule may match it.

Changing the broad rule from deny to ask would not make the listing silent either. A matching ask rule prompts for confirmation even when a more specific allow rule matches the same call.